Some jobs call for working inside an app on the user's own machine, with Claude clicking, typing, and moving around the screen itself. Claude Desktop has to be open for this. A Pro, Max, or Ultra subscriber has the ability on their plan, whereas a Team or Enterprise organization receives it as a gradual beta rollout that an owner must turn on. The feature is called computer use, and it sits outside the default confirmation Claude gives before permanently deleting files in connected folders.